Reps on a business development team cover different segments, work different books of accounts and follow different workflows. Because of that variation, Anthropic's business development team does not tie a shared Claude skill to a single person's routine, and instead keeps it general so it can adapt across the team. John Albert, a rep on that team, passed the same approach along in August 2026 as a tip for other teams getting started with Claude.